**One startup output for both the briefing and the name**

Halfway through an authentication rewrite, Jonas starts each Claude Code session by typing out his branch, his uncommitted files and the issue number, and then renames the session. He wonders whether that takes two separate scripts.

One SessionStart hook is enough. It runs when a session starts or resumes, and a single JSON output can carry both fields:

```json
{
  "hookSpecificOutput": {
    "hookEventName": "SessionStart",
    "additionalContext": "Current branch: feat/auth-refactor\nUncommitted changes: src/auth.ts, src/login.tsx\nActive issue: #4211 Migrate to OAuth2",
    "sessionTitle": "auth-refactor"
  }
}
```

`additionalContext` places the three lines, separated by `\n`, in Claude's context before the first prompt. `sessionTitle` names the session `auth-refactor`, and it applies when the hook's `source` input, which says how the session began, is `"startup"`, `"resume"`, or `"fork"`. Both sit inside `hookSpecificOutput` beside `hookEventName`.